**Q: We want to ship a security product where customers type their own prompts to Claude using our CVP access. Which form do we fill out?**

There isn't one yet. Anthropic's Cyber Verification Program (CVP) classifies a product where customers can prompt the model as an unconstrained product, and approval for that type is not yet available. The label covers any customer-facing product that is neither a managed service nor a constrained product.

Those two types are accepting applications. In a managed service, your staff operate Claude and customers get only reviewed, finished deliverables. In a constrained product (Defense Access, data retention required), customers use your tool for defensive work but can't direct the model or see raw output. Launching without explicit approval violates the CVP terms and is grounds for removal.